One helper function in a furniture retailer's support bot turns all text into vectors the same way, whether it is a shopper's question or a page of assembly instructions. The bot does retrieval-augmented generation (RAG): it fetches passages and hands them to Claude. Embeddings come from Voyage AI by MongoDB, since Anthropic offers none.

The helper should tell Voyage AI which kind of text it is sending. For any retrieval task, RAG included, set `input_type`; do not omit it or pass `input_type=None`. The label can produce better dense vectors and so better retrieval quality. In Python with `voyageai`:

```python
import voyageai

vo = voyageai.Client()
pages = ["Attach the legs before turning the table upright."]
page_embds = vo.embed(pages, model="voyage-4", input_type="document").embeddings
query_embd = vo.embed(
    ["Which part goes on first?"], model="voyage-4", input_type="query"
).embeddings[0]
```

Searched texts are documents, and the questions are queries.